Creating an environment for Claude Managed Agents through the SDK requires no hand-written beta flag, even though the product is in beta. An environment is the configuration template used to start session containers, and a TypeScript request for one can look like this:

```ts
const env = await client.beta.environments.create({
  name: "my_env",
  config: { type: "self_hosted" },
});
```

The beta identifier still accompanies the request, because the SDK supplies it on its own. The string that it adds is `managed-agents-2026-04-01`.